Speed and local strength are two things worth examining before a researcher commits to a fixed project parameter. On speed, the prompts concern a test article that can be built fast, conditions that allow a go/no-go call early, and the quickest route to feedback. On strength, they turn to what the lab knows, what core facilities can do, what collaborators excel at, and the researcher's particular mix of skills. Both sets of prompts appear in Phase 5 of the Parameter Fixation Strategy reference in Anthropic's bio-research plugin.